**Nightly connector inventory job and a planned Compliance API shutdown**

*We have a scheduled job that reads plugins, connectors, and connector requests through the Admin API using `read:compliance_org_data`. Another team wants the Compliance API off for a few days. Should I pause my job?*

Pause it, or expect it not to get that data. Although the calls go to the Admin API, reading plugins, connectors, and connector requests with the `read:compliance_org_data` scope works only while the Compliance API is on. Keys can't perform those reads during the off period, and they can again after the Compliance API is re-enabled, so resume the job then.

Tell the other team about a cost that isn't temporary: Activity Feed activity that goes unrecorded in those days can't be recovered.